**Replit, Lovable, Vercel, and Wix on Claude Design**

Replit, Lovable, Vercel, and Wix each described how Claude Design connects to building apps. Replit said that its Claude Design MCP integration lets builders design on-brand apps in Claude Design and then build, refine, and ship them in Replit. Lovable said that ideas can be brought to life inside Lovable as production-ready applications. According to Vercel, a polished, on-brand interface can be pushed straight to Vercel to ship. Wix said that Claude Design connects to Wix Headless, which gives designers a straight path to Wix's backend infrastructure.